**Getting context back when returning to a Claude Code session**

Coming back to a session after time away was the situation addressed by a feature in Claude Code 2.1.108, released on April 14, 2026. Called recap, it supplied context on return and could be adjusted in `/config`. If telemetry was disabled, 2.1.108 offered `CLAUDE_CODE_ENABLE_AWAY_SUMMARY` to force the feature on; a day later, 2.1.110 enabled it for those users as well. To request one by hand, the user typed `/recap`.